**Q: Prereqs for connecting a customer-held bucket to EFS?**

For Enterprise Frontier Safeguards (EFS, in beta) on Claude Platform, confirm these on your side first:

- **Role:** you are an Organization Admin.
- **Customer:** you have onboarded them, and Anthropic has approved their user profile. Onboarding alone doesn't satisfy this; the approval is required too.
- **Access:** you have checked that your organization has access to EFS.
- **Keys:** if you will register the customer's key, check access to customer-managed keys as well. That check applies only when a customer key is part of the setup.

These steps cover Claude Platform. On another platform, begin with EFS availability for that platform.